Section 6.1.1 of the FDA Clinical Protocol Template in the anthropics/healthcare clinical-trial-protocol skill gives a checklist of information that a device study's protocol should include. Three items carry no qualifier: device size(s), device model(s), and a description of each component. Three more are marked "if applicable": device settings and programming, duration of implant or exposure, and frequency of exposure.